`PrefixMismatchBehavior` is the C# and Go SDK name for the Claude API's `prefix_mismatch_behavior`, the beta setting (header `thinking-binding-controls-2026-08-01`) for thinking that fails the preserved-thinking prefix check. Its companion fields follow the same per-language casing:

| Python | Java, PHP | C#, Go |
| --- | --- | --- |
| `block_binding` | `blockBinding` | `BlockBinding` |
| `prefix_mismatch_behavior` | `prefixMismatchBehavior` | `PrefixMismatchBehavior` |
| `input_transformations` | `inputTransformations` | `InputTransformations` |

The first row is the object inside `thinking` that holds the setting, and the last is the response array that lists dropped thinking blocks.